**Q: My artifact stores data and has multiplayer. Once it's on my Claude profile, can strangers mess with the data or join in live? Can I tell who stopped by?**

Visitors can't add, change, or delete the artifact's saved data. Editors, the people you invite to edit the artifact, can do all three. What Editors add can show on your profile, and they can invite other Editors.

Live features, like shared cursors or multiplayer, don't work for visitors, so people arriving from your profile can't join a live session. You also can't see who's visiting. Claude profiles are in beta on Ultra plans, and adding artifacts to one requires Ultra.